**List Telemetry Destination Workspaces**

List Telemetry Destination Workspaces is a beta organization endpoint of the Claude API. It lists the workspaces on a telemetry destination's workspace list, and it orders them newest entry first. The HTTP method is `GET`, and the path contains a single placeholder, `{destination_id}`, which stands for the destination whose list is being read.

```
GET /v1/organizations/telemetry_destinations/{destination_id}/workspaces
```